"Guardrails that limit instructions" is a category with two members in Anthropic's guidance for non-promptable Claude offerings, which are offerings whose products enforce limits on end customers. The first, writing every instruction yourself, keeps end customers from changing the system prompt, choosing Claude's tools, or adding "custom instructions." The second, protecting against hidden instructions, addresses directions that can arrive inside files, transcripts, and web pages.